A research software engineer named Adaeze wants her own script to look at every file write Claude Code plans, and to have a say before anything touches the disk.

The PreToolUse hook fits. Anthropic's December 11, 2025 hooks article calls it the most commonly used hook. It fires after Claude chooses a tool but before the tool actually executes. The script can inspect the planned action and approve it, block it, request user confirmation, or modify the parameters. A matcher filters which tools trigger the hook, so `"Write"` restricts it to file writes:

```json
{
  "hooks": {
    "PreToolUse": [
      {
        "matcher": "Write",
        "hooks": [
          {
            "type": "command",
            "command": "/path/to/validate-file-path.sh"
          }
        ]
      }
    ]
  }
}
```

Adaeze adds this JSON to her settings file and points the command at her script.